`GET /v1/organizations/analytics/apps/chat/projects`, the Get Chat Project Usage endpoint of the Claude API, has two access requirements. The organization must be on a Claude Enterprise plan, and the API key used for the request must have the `read:analytics` scope. The `anthropic-version` header is optional on this endpoint, so a request may include it, as below, or leave it out.

```bash
curl https://api.anthropic.com/v1/organizations/analytics/apps/chat/projects \
    -H 'anthropic-version: 2026-10-21' \
    -H "Authorization: Bearer $ANTHROPIC_API_KEY"
```